`sk-ant-api01-...` is the prefix of a Compliance Access Key, the claude.ai key type for the Compliance API. Its uses are the Activity Feed, chats, files, projects, users, organization metadata, organization settings, and sessions in apps such as Cowork and Claude Code. It works with every Compliance API endpoint apart from parts of the Safety Cases API. To create one, open the API settings page in claude.ai, listed as **API** under **Organization settings**.